**What exactly gets removed from the device when someone signs out of Claude for Outlook or a different account takes over?**

At a sign-out or an account switch, Claude for M365 deletes these items from the storage it is using:

- Saved Outlook conversations and their attachments.
- The writing style guide, scratchpad, saved edits to drafts, and draft preferences in the `claude-mail-style` store.
- The text in the Writing style field, and the text that Claude added to the Outlook Instructions field.
- Everything in the `claude-office-snipped-results` store except the time of that deletion.

None of it can be recovered afterwards, because no server keeps a copy. Memory notes and conversations in Excel, PowerPoint, and Word are kept.